**How do I confine agents to one shared `staging` branch plus their own feature branches? Self-hosted Claude Managed Agents.**

Put two entries in `git.allowed_push_refs` (`CMA_GIT__ALLOWED_PUSH_REFS`), each under `refs/heads/`:

- `refs/heads/staging` allows exactly that branch, because it has no trailing `/`.
- `refs/heads/bots/` allows every branch beneath it, such as `bots/update-deps`, because it ends in `/`.

Other branches, including `main`, stay closed to pushes. The setting has no default, and agents can't push at all until you fill it in. Two kinds of push fail whatever you list: the server always refuses one that deletes a branch, and one that changes something other than a branch, such as a tag.